**The `x-api-key` header and 401 errors in the Claude for Government Analytics API**

`x-api-key` is the header that carries your admin API key to the Claude for Government Analytics API. A key sent as `Authorization: Bearer` isn't read and produces a 401 with `x-api-key header is required`, so set the header yourself if your client or SDK sends only Bearer. A 401 with `invalid or revoked admin API key` means you should check the key or create a new one. Deactivating an organization revokes its keys. While the API is in beta, the `anthropic-beta` header is also required:

```http
x-api-key: <your-admin-api-key>
anthropic-beta: analytics-usage-cost-2026-08-24
```